**Q: What's Seer, and what could it do at launch?**

Seer is the AI debugging agent built by Sentry, the software monitoring platform. At launch, it used Claude for three jobs: analyzing Sentry's telemetry (the stack traces, profiling data, trace connections, logs, spans and metrics that Sentry provides for each error), identifying root causes, and suggesting code fixes. Anthropic's case study on Sentry says developers at every level got faster as a result. That first version stopped at a diagnosis and a suggested fix, leaving developers to write the code and open the pull request. Sentry later extended Seer to automated fixing with Claude Managed Agents.